"AI Fluency: Framework and foundations" on Claude Academy covers the technology behind AI tools as well as its 4D framework for collaboration (Delegation, Description, Discernment, and Diligence). One learning objective is that, by the end of the course, learners can describe how generative AI and large language models work. That objective includes their key capabilities and their limitations.